**Q: We use Claude through a cloud provider and not only Anthropic's own API. Where can we actually connect remote MCP servers from a Messages request?**

The feature you need is the MCP connector, which attaches remote Model Context Protocol (MCP) servers to a Messages API request without a separate MCP client. Four platforms offer it:

- Claude API
- Claude Platform on AWS
- Claude Models on Google Cloud (Anthropic managed)
- Microsoft Foundry

Its status is beta on all four, so none of them has it outside beta. The beta header listed for the feature is `mcp-client-2026-11-21`. Note the exact product names: the AWS offering is Claude Platform on AWS, and the Google Cloud offering is the Anthropic-managed one.